**Choosing which batch requests can be continued**

A batch can mix short jobs with long ones, and a developer may only care about continuing the long ones if they stop partway. The Resumable Messages beta allows that choice, because it's enabled on each request separately in the Claude Message Batches API. Enabling it isn't a promise of a resumption token, since an early stop with no token remains possible. For every request worth continuing, add `"resumption": {"type": "enabled"}` to its `params`.